**Fable 5 in Claude Code's `/advisor`**

Fable 5 returned as an advisor option in Claude Code's `/advisor` command with version 2.1.232. The offer came with a condition: it applied to organizations that have Fable access. Consent for usage credits is set up through a separate command:

```
/model fable
```

The Claude Code changelog describes the model as offered "again" in that release.